**The Claude Academy RAG example: similarity scores**

The Claude Academy example of retrieval-augmented generation (RAG) uses an imaginary embedding model that returns two numbers, a medicine score and a software engineering score. A user asks what the software engineering department did this year. Cosine similarity, where 1.0 means very similar, gives the query 0.983 against the Software Engineering chunk and 0.398 against the Medical Research chunk. The vector database therefore returns the Software Engineering chunk as the context for Claude.